"We're on Microsoft Foundry" is all that a concert venue's IT contact wrote. The freelancer building the venue's stage-scheduling agent needs it to reconsider the running order after each calendar lookup, and cannot pick a model from that sentence.

The needed capability is interleaved thinking, in which Claude reasons about a tool result before the next call or the answer. On Microsoft Foundry, its model support through the Messages API differs by hosting option:

| Hosting | Available | Beta |
| --- | --- | --- |
| Hosted on Anthropic | 17 models | 2 (Claude Opus 4.5, Claude Haiku 4.5) |
| Hosted on Azure | 7 models | 1 (Claude Haiku 4.5) |

So the freelancer's first question is which hosting the venue uses. The beta models interleave only with the deprecated extended thinking and the header `interleaved-thinking-2025-05-14`. Claude Sonnet 5.5, for one, is Available under both options.